**Why a launch checklist shouldn't stop at the status label**

A warehouse-inventory team writes a go-live checklist for its Claude assistant. One line reads "storage shows Active, so everything is being saved to our Google Cloud Storage bucket."

That line claims too much. The team uses customer-owned storage in Enterprise Frontier Safeguards (EFS), a beta Claude Platform offering that keeps a workspace's Sealed Safety Data in the customer's bucket. In the Claude Console, **Active** means that at least one workspace is set to use the bucket, and the status can show before any objects arrive.

A better checklist item is to send test requests with no sensitive data and then list `safeguards-data/slab/` in the folder named after the Anthropic organization ID. Even that check has a limit. Objects under `slab/` show that Sealed Safety Data arrives. They don't show that Transcripts or Safety Cases, the unsealed files that the team can read, are arriving.